A team that is starting a new Claude integration, wants the full set of features, or prefers to deal with Anthropic directly has three needs that point to the same option. That team would like the newest models and features available without an intermediary, with Anthropic sending the bill and providing support. The access route designed for this is the first-party Claude API, as opposed to reaching Claude through AWS, Google Cloud, or Microsoft Azure.